`Required flag` is the error a pharmacy-chain chatbot developer keeps seeing, although her script prints a complete agent definition. She tried a pipe into the `ant` CLI, Anthropic's command-line tool for the Claude API, and then process substitution:

```sh
node build.js | ant beta:agents create
ant beta:agents create < <(node build.js)
```

Both forms have the same weakness. `ant` checks stdin once and waits at most 10 ms. If nothing has arrived by then, it doesn't read stdin at all. With a required field missing, it usually stops with the `Required flag` error. With no required field missing, it sends the request without the body and gives no warning.

Capturing the output first makes it ready when `ant` starts (here-strings work in bash and zsh):

```sh
body=$(node build.js) && ant beta:agents create <<<"$body"
```